Some developers want to see how much speed a Claude application would gain by giving up some eval score, for instance with a smaller model or lower effort. For them, faster but lower-scoring candidates should stay on the list, each showing its time and score beside the current setup's figures, with the final selection left in their hands. Choosing "Allow a quality drop" in the `/claude-api latency-optimize` workflow gives this behavior, in place of the default "No drop" setting.